**Do linked tools need to be set up again in PowerPoint?**

Lena, a freelance event planner, linked her Google Drive and Notion accounts to Claude.ai months ago. She has just started using Claude inside PowerPoint for a venue proposal and expects to repeat the linking for the new tool.

She can skip that step. Those links are connectors, which are integrations that let Claude read from and write to platforms like Google Drive, Notion or Confluence directly. Any connectors that a user has set up in Claude.ai carry over to the Claude for PowerPoint add-in. Lena's Google Drive and Notion connectors are therefore available while she works on the proposal, and she can ask Claude to pull data from either one to build her slides.